Questions such as who a colleague reports to, where someone works, what their work email is, or who sits on a given team can be answered in Claude from an organization's UKG records. The employee directory, employment details, work locations, work email, reporting lines, team rosters and org charts are all readable, within the limits of the user's UKG permissions. UKG Bryte is the plugin in the Claude marketplace that provides this read access.